**Format rules for the `metadata.anthropic_cookbook` value**

The `metadata.anthropic_cookbook` tag marks a Managed Agent with the quickstart that created it, using a value such as `claude-quickstarts/chat-sdk`. The CLAUDE.md of the anthropics/claude-quickstarts repository says to use lowercase letters, digits and hyphens only. A value in any other shape is ignored for attribution, and no error appears to warn the developer. Sessions inherit the tag from their agent, which means that session metadata needs nothing added.